**`response.content` after an advisor turn**

`response.content` holds the blocks that Claude returned, and when the beta advisor tool (`advisor-tool-2026-03-01`) was consulted it includes `advisor_tool_result` blocks with the outcome of that consultation. In a multi-turn Claude API conversation, all of it goes back into `messages` on the next turn, with nothing filtered out:

```python
messages.append({"role": "assistant", "content": response.content})
```

This Python line keeps the advisor blocks intact. It also covers an advisor such as Claude Opus 5.6, whose output arrives under `encrypted_content` and can be replayed but not read.